Remote sessions can disappear from a Claude Enterprise organization's Compliance API results because the project they belonged to was removed. Both routes have this effect: a Compliance API deletion of the project removes its remote sessions, and a deletion by a user removes the sessions of the project's conversation and threads. The behavior applies to projects in the new projects experience.